**Which privacy guidance covers Claude Code on a consumer plan**

A person who uses Claude Code through a Pro or Max account and wants to know about deleting data should not rely on the Anthropic Privacy Center guidance for Team and Enterprise plans, which is written for commercial products. The same goes for Free and Ultra accounts, with or without Claude Code. Anthropic covers all four plans in separate guidance, because it treats them as consumer products.